Farah, an IT administrator, has put a claude.ai connector on her organization's block list for Claude Code because it clutters the team's sessions with tools they don't use. She wants the block to hold when developers work in cloud sessions or on the company's own runners as well.

The setting that fits is `deniedMcpServers`, the list of MCP servers that are denied. Claude Code 2.1.328 (November 19, 2026) changed entries of the form `claude.ai <name>` to apply to that connector in cloud and self-hosted runner sessions too.

Farah checks that her entry uses that form, `claude.ai` followed by the connector's name. From 2.1.328, that one entry covers the connector in those remote sessions. Administrators with existing entries in this form should expect the connector to be denied in cloud and self-hosted runner sessions after the update.